**Q: Once the dust settles after a scare, can't I just restart the same MCP tunnel and carry on?**

That isn't how recovery works for MCP tunnels on Claude Platform, which are in research preview. After a suspected compromise, the affected tunnel is archived, which invalidates its tunnel token and detaches its domain. Service returns on a fresh tunnel that you re-provision.

Replacing the tunnel covers only part of the credentials involved. The affected MCP servers may have issued OAuth tokens, and any such tokens should be rotated too.

Before the new tunnel goes online, inspect the proxy, cloudflared and MCP server logs for the window of suspected compromise. The suspected breach should also be reported to Anthropic support. If you use Claude Enterprise, follow its own compromised-tunnel steps instead.